# How to Upload a Minimal Custom Skill with the Anthropic Python SDK

A custom skill teaches Claude an organization's own way of doing a task. These steps create the smallest valid skill and register it through the Skills API.

## 1. Make the folder

A skill is a directory, and `SKILL.md` is the one file it must have. Extra `.md` files, a `scripts/` folder for executable code and a `resources/` folder for templates and data can be left out.

```
brand-guidelines/
└── SKILL.md
```

## 2. Write the frontmatter

`SKILL.md` needs YAML frontmatter, a block of metadata at the top of the file, with two required fields:

- `name`: lowercase alphanumeric with hyphens, at most 64 characters.
- `description`: a brief statement of what the skill does, at most 1024 characters.

```markdown
---
name: brand-guidelines
description: Applies the company's colors and typography to documents.
---

Use the company palette for headings.
```

The markdown instructions for Claude follow the frontmatter.

## 3. Create the client

In Python SDK 2.x the Skills API is generally available, according to the Claude Cookbook notebook "Building Custom Skills for Claude" (published October 15, 2025). You pass no beta header to use `client.skills`.

## 4. Send the directory

The `files_from_dir` helper supplies the folder's files. It is imported from `anthropic.lib`, while the client class comes from `anthropic`.

```python
import os
from anthropic import Anthropic
from anthropic.lib import files_from_dir

API_KEY = os.getenv("ANTHROPIC_API_KEY")
client = Anthropic(api_key=API_KEY)

skill = client.skills.create(
    display_name="Brand Guidelines",
    files=files_from_dir("brand-guidelines"),
)
print(skill.id)
```